# Lab exercise: your first transcript request

**Goal.** Fetch a local session transcript from the Compliance API and identify the person behind it. Local sessions are those that run on a user's machine, such as Cowork in Claude Desktop. You need a Claude Enterprise organization and a Compliance Access Key with the `read:compliance_user_data` scope.

**Before you start.** The output is unredacted. Any URL, credential, or personal detail in a prompt, an assistant reply, a tool call, or the text of a tool result is returned as it was sent, shortened only by size truncation. Handle the response as sensitive material.

**Step 1: request the messages.** Add `/messages` to the session's path.

```bash
curl --fail-with-body -sS \
  "https://api.anthropic.com/v1/compliance/apps/sessions/local/clls_01HxKpLmNoPqRsTuVwXyZaBc/messages" \
  -H "x-api-key: $ANTHROPIC_COMPLIANCE_ACCESS_KEY" \
  -H "anthropic-version: 2026-10-21"
```

Find the three top-level keys: `session` (an envelope of session metadata), `data` (the messages on this page), and `next_page`.

**Step 2: decide whether you are done.** Counting messages won't tell you. With no `limit` set, a page holds up to 100 messages, and you can ask for as many as 1,000, but a response that reaches its size limit stops short. If `next_page` holds a value, repeat the call with that value as `page`. Stop at `null`.

**Step 3: name the user.** `session.user.email_address` reads `null`, as it does in every messages response, because this endpoint doesn't resolve addresses. It is no evidence of a deleted account. Copy `session.user.id`, then match it against the local session list, or call `GET /v1/compliance/apps/sessions/local/{session_id}` for the same session.

**Check yourself.** Can you say why a 37-message page might be followed by another one?